A ticket in a translation agency's project tracker was closed as done, yet the reviewer can't find the agent's glossary changes anywhere in the repository. The developer who closed it had read the server log, seen `ok`, and moved on.

That log entry is weaker evidence than it looks. A self-hosted Claude Managed Agents server writes a `git push ref` log line with an `outcome` field, and the field can read `ok` even for a push that the Git host rejected. The line alone doesn't establish that the commits arrived.

The dependable test is on the Git host. Before treating an agent's work as saved, the developer looks up the branch that the agent was told to push to and confirms there that the changes are present. The agency now closes such tickets only after that check.